A technical writer drafts a six-line prompt in Claude Code, dislikes the last sentence, and presses `Ctrl+U` out of habit to trim the current line. The whole draft vanishes.

That behavior came with Claude Code 2.1.111, released April 16, 2026. Before it, `Ctrl+U` deleted to the start of the line; the release changed the shortcut to clear the entire input buffer, meaning everything typed into the prompt. The draft was recoverable: pressing `Ctrl+Y` restored it.

A second shortcut changed in the same version. `Ctrl+L` began forcing a full screen redraw in addition to clearing the prompt input. If the writer's terminal looked garbled, `Ctrl+L` would repaint it, but it would also empty the prompt, which matters when an unsent draft is sitting there.